Not every item in a streamed Claude response on Amazon Bedrock holds text, since the stream mixes several kinds of events with separate jobs. The event that signals a new content block is `contentBlockStart`, and the one that delivers pieces of generated text is `contentBlockDelta`. The remaining types a developer will encounter when iterating the stream from `converse_stream` are `messageStart`, `contentBlockStop`, `messageStop` and `metadata`, which brings the set to six named event types.